A **Beta token** can appear on the page of a research preview MCP tunnel in Claude Enterprise. Unlike the setup tokens and connect tokens listed on a tunnel's page, it offers no **Revoke** action. If it could be exposed, an Owner (the Owner or Primary Owner role in the claude.ai organization) rotates it. That Owner has a second duty in this case, which is to contact the organization's Anthropic account team.